Consider a company on Google Cloud that wants to serve Claude Sonnet 5.5 to customers under Enterprise Frontier Safeguards (EFS), the beta Messages API offering where the company or customer holds the safety data bucket. Claude Models on Google Cloud (Google managed) would not fit, since its EFS support for customer traffic stops at Claude Fable 5, 5.1 and 5.2. The offering whose list spans Fable, Opus, Sonnet and Haiku versions, Claude Sonnet 5.5 among them, is Claude Models on Google Cloud (Anthropic managed).